`couchbase-query-optimizer` is the skill in the Couchbase plugin for Claude that diagnoses and tunes slow Couchbase SQL++ / N1QL queries. It is meant for use whenever a user asks about query performance, slow queries, EXPLAIN plans or why an index isn't being used. Questions about IntersectScan and PrimaryScan are also among the cases its description names.